Turning Claude on or off by hand (`enabled`) or changing the guest policy by hand (`guest_policy`) is refused in claude.ai and Slack whenever Claude Tag read-only mode is active. The refusal holds for a channel, a group direct message, a workspace, and the Slack defaults, meaning the **Slack** page for Claude Tag in claude.ai. Read-only mode is tied to the Claude Tag API, a beta offered to Claude Enterprise organizations alone.